# Glossary: token accounting for Claude API prompt caching

**Breakpoint.** A `cache_control` marker. The prompt prefix up to that position can be written to the cache and read back by later requests.

**Cache read (`usage.cache_read_input_tokens`).** The tokens of the current request that were served from the cache. They are billed at a discount, and the cache-read price depends on the model. When a multi-turn loop is healthy, this number spans the whole prior prefix and rises from one turn to the next.

**Cache write (`usage.cache_creation_input_tokens`).** The tokens that the current request stored in the cache, billed at a premium of about 1.25×. In a steady loop the count stays small compared with the conversation. It approximates the previous assistant output plus the input that was just appended.

**Delta.** The part of the prompt past the highest cache hit. Writes are billed only for this part, which explains the two patterns above: a request reads everything accumulated so far and writes only what the last turn contributed.

**Uncached input (`usage.input_tokens`).** The tokens processed at full price, with no cache involvement. Despite its name, the field is a remainder. In a healthy cached loop it holds just the tail after the last breakpoint, so an agent that has worked for hours and shows 4K here received the rest from the cache.

**Total prompt size.** The sum of the three fields:

```
input_tokens + cache_creation_input_tokens + cache_read_input_tokens
```

With illustrative values of 300 uncached, 1,700 written and 58,000 read, the prompt held 60,000 tokens. A report built on `input_tokens` alone would show 300.